Viktor tuned the reasoning settings of his chemistry-homework helper for one model. For the substitute that handles declined requests, he would like that model's own standard behavior and not his tuned configuration.

In the beta Claude Messages API, he sets the `fallbacks` entry's `thinking` to `null`. With the `server-side-fallback-2026-07-01` beta header, the attempt then uses the thinking `type` that the fallback model uses when a request leaves out `thinking`.

```json
{
  "fallbacks": [{"model": "SUBSTITUTE_MODEL", "thinking": null}]
}
```

An entry that omits `thinking` gets the same result when the request sets no `thinking`, or when the fallback model doesn't support the request's thinking type. One exception exists: an unsupported `between_tools` becomes `disabled` where the model supports that. The request's `thinking.display`, which controls how thinking content appears in the response, still applies where the fallback model allows it.